Claude Fable 5.2 ran a security audit lasting 10–12 hours for an unnamed customer quoted on Anthropic's AI agents solutions page. The customer reported that the model sent out about 170 reviewer agents during the job. It returned three things: a write-up, pull requests containing fixes, and a policy proposal. The duration and agent count are the customer's own figures.